**What exactly is a "Skill" in Claude?**

*I keep seeing the word Skills in the Claude app. Is it a plugin, a prompt, or something else?*

A Skill is a folder. Inside it are instructions, scripts, and resources, and Claude loads that folder dynamically to perform better on a specialized task. A useful way to picture one is as a package of expertise: it teaches Claude how to complete one specific kind of job in a repeatable way. So it is more than a single prompt, because it can carry scripts and supporting resources along with the written instructions. If you have had Claude produce an Excel spreadsheet or a PDF, you have already seen Skills working.